Hana is writing validation code for a reporting pipeline that pulls data from the Claude platform's beta organization Analytics API. One column describes context window size, and she needs to know every value her parser has to accept so that it neither rejects good rows nor invents categories.

The type is `BetaAnalyticsContextWindow`, and it has exactly two possible values:

```
BetaAnalyticsContextWindow = "0-200k" or "200k-1M"
```

Both are strings naming a range, so her check should compare them as text and match the spelling exactly: a lowercase `k` in `"0-200k"`, and a lowercase `k` with an uppercase `M` in `"200k-1M"`. A dropdown or chart legend built on this type needs two entries, one for `"0-200k"` and one for `"200k-1M"`.